The digest template of the reg-feed-watcher skill, in the regulatory-legal plugin of Anthropic's claude-for-legal repository, is titled "Regulatory Feed Check — [date]". It opens with the period, feeds checked and items found, followed by a Bottom line giving the gaps that need action and the top 3. Three tiers follow: 🔴 Always material, where each item recommends running policy-diff against the likely affected policy; 🟡 Review-worthy; and 📝 FYI, with titles and links only. After the tiers come the updated last-check timestamp and the number of proposed rules (NPRMs) with open comment decisions, reviewable through `/regulatory-legal:comments`.